Someone renamed an argument in a brewery's tour-booking function last week and forgot the separate file that tells Claude which arguments exist. The two drifted apart, and bookings broke.

The Claude Python SDK has a helper that removes the second copy. `beta_tool` is a decorator that turns an ordinary function into a tool the beta tool runner, `client.beta.messages.tool_runner()`, can run. It derives the input schema, meaning the description of the arguments Claude should pass, from the function's signature. The schema therefore sits beside the implementation.

```python
import json
from anthropic import beta_tool

@beta_tool
def book_tour(guest_name: str, start: str) -> str:
    """Book a brewery tour.

    Args:
        guest_name: Name on the booking.
        start: Start time in ISO 8601 format.
    """
    return json.dumps({"status": "booked"})
```

The decorated function is then passed as `tools=[book_tour]`.